A developer of a product comparison feature for an online shop wonders how much reasoning Claude does before a brief recommendation, and whether turning the setting up changes that much. On the Claude API the setting is effort, which determines how many tokens Claude spends on a response, and usage data reports thinking tokens as their own count.

Anthropic ran one prompt, a request for a recommendation in under 200 words, three times per level on Claude Opus 5.5. Thinking tokens were 14–16 at `low`, 77–97 at `medium`, 19–116 at `high`, 234–275 at `xhigh` and 2,958–6,427 at `max`.

Those ranges depend on the prompt and the model. The shop's developer can collect matching numbers by sending real comparison requests at each level and reading `response.usage.output_tokens_details.thinking_tokens` in the Python SDK.